**Required keys on a Claude Approvals rule**

`purpose` and `paths` are required on every rule in `.claude/approvals.yml`, the Claude Approvals policy file for pull request approvals. `purpose` is one line of text saying why the rule exists. `paths` is a list of patterns naming the changed files that the rule matches. Those two aren't enough alone: the rule also needs at least one of `verdict`, `advisory`, and `findings`. This rule meets the requirement with a `verdict`:

```yaml
  - purpose: "Every change takes one person."
    paths: ["src/**"]
    verdict: { claude: comments, seats: 1 }
```